Which hosts was the agent allowed to contact when it produced last month's report? A client of a sports-statistics service asked exactly that, and the developer, who adjusts the sandbox setup most weeks, went looking for a history of earlier settings.

Claude Managed Agents (beta) keeps no such history for environments, the sandbox configurations that sessions reference by ID. Environments are not versioned, so a session's environment ID does not by itself reveal which configuration was in force when that session ran.

A developer who updates an environment often should maintain a personal record of the changes. For this service, that could be a dated log noting each edit to `packages` or `networking`, kept beside a list of sessions and their start times. Matching the two shows which configuration each session used, and it has to be started before the question comes up.